**`session.thread_status_terminated` signals done, not the returned value**

`session.thread_status_terminated`, seen on the primary thread's stream, is how a Claude Managed Agents (beta) client learns that a workflow run's thread is done. A workflow is a program written by the primary thread's agent and run by the server, and its threads return results to it. No event records such a result, so the terminated event confirms completion without telling you what the thread handed back.